**Beta endpoint, C#, need to attach a tool definition. Which property?**

Use `Tools` on `MessageCreateParams`. When the call goes through `client.Beta.Messages.Create` in the Anthropic C# SDK, the value is an array of `BetaToolUnion`, with each tool definition as an element:

```csharp
using Anthropic;
using Anthropic.Models.Beta.Messages;

AnthropicClient client = new();

var response = await client.Beta.Messages.Create(new MessageCreateParams
{
    Model = "claude-opus-5-6",
    MaxTokens = 4096,
    Betas = ["<beta-flag>"],
    Messages = [ new BetaUserMessageParam { Content = "..." } ],
    Tools = new BetaToolUnion[] { new BetaSomeTool { ... } },
});
```

`BetaSomeTool { ... }` is a stand-in. Swap in the actual beta tool class and its fields; for Claude's advisor tool, that class is `BetaAdvisorTool20260301`. The `Tools` line is there for tool features, so a beta feature that involves no tool can go without it.